**A bulk text replacement that skipped the house style**

Ines runs the localization files for a mobile app. She has a rule telling Claude never to alter placeholder tokens in translation files, and she limited it to those files. One afternoon Claude renamed a string in one of them with `sed -i` and broke a placeholder, as if the rule didn't exist.

For that change, the rule wasn't in context. In Claude Code, a path-scoped rule (a file in `.claude/rules/` with a `paths` field in its frontmatter) doesn't load when Claude modifies a matching file through a shell command like `sed -i`. It loads on Read, Write, or Edit tool use, or on a Bash command that counts as a read.

To cover shell edits as well, Ines puts the placeholder instruction in a rule that loads when a session starts. A rule in the project's `.claude/rules/` without a `paths` field loads at launch.